A reader needs to know which system to check a value against, and where in it to look. For that reason CAIS's name, the citation id and the page always survive in a citation carried into a document, while the file name alone may be shortened. Claude places the citation after a value taken from a numbered sentence or row of an answer by CAISey, CAIS's assistant, with all listed pages, and adds none for an unnumbered sentence. The shape is:

```
[CAIS citation <citation_id>: <file name>, page <n>]
```

The Claude for Financial Advisors plugin prescribes it in `ask-caisey.md`.